**Can a quick calculation count as zero data retention?**

*If Claude just runs a few lines of arithmetic in the sandbox, with no uploads, is that call ZDR?*

No. Eligibility for zero data retention (ZDR) is stated for the endpoint and tool together: `/v1/messages` with the `code_execution` tool is not eligible. Code execution runs in server-side sandbox containers, and container data is retained for up to 30 days. That period applies to everything processed in the container, so execution artifacts and outputs count even when you upload nothing.

A workload that requires zero data retention therefore can't depend on the code execution tool. Separately, any file that code execution creates in the Files API stays until you delete it.